An Amazon S3 bucket can hold the Files API contents of a self-hosted Claude Managed Agents server once three keys are in place: `store.backend` set to `postgres`, `files.store.backend` set to `s3`, and `files.store.s3.bucket` set to the bucket name. A fourth key depends on the environment. Where `AWS_REGION` is set, the server takes the Region from it by default. Where it is missing, the Region must be given in `files.store.s3.region`.